**Choosing the AWS region for Bedrock inference**

To tell Claude Desktop on 3P, the third-party inference configuration of Claude Desktop, which AWS region its Bedrock runtime endpoint is in, an administrator supplies a region string such as `us-east-1`. The in-app configuration window labels this setting **AWS region**, and the Bedrock Mantle provider honors it. The underlying key, supported from version 1.2581.0 onward, is `inferenceBedrockRegion`.